Rafael teaches a workshop where each attendee brings their own Claude API account, some years old and some opened last week. His exercise edits an earlier message and resends Claude's reasoning, and he needs everyone to see the same rejection.

Strict prefix binding, requested through a beta header, gives that consistency. Claude Sonnet 5.5 binds each thinking block to its conversation prefix: the system prompt, the `tools` array and earlier messages. Accounts created on or after August 31, 2026 get a 400 on a mismatch by default, while older ones must opt in. This Python SDK call behaves the same on any account:

```python
response = client.beta.messages.create(
    model="claude-sonnet-5-5",
    max_tokens=16000,
    thinking={
        "type": "adaptive",
        "display": "summarized",
        "block_binding": {"prefix_mismatch_behavior": "error"},
    },
    output_config={"effort": "xhigh"},
    tools=tools,
    betas=["thinking-binding-controls-2026-08-01"],
    messages=messages,
)
```

The call goes through `client.beta.messages`, and `"error"` tells the API to reject a mismatched request. Thinking tokens count toward `max_tokens`, so 16000 leaves headroom.